**Verifying a Claude Code connection to Google Cloud**

Two things need confirming after configuring Claude Code for Claude Models on Google Cloud (Anthropic managed): that the provider is selected, and that the credentials and IAM role function. The provider is selected when the `API provider` line includes `on Google Cloud`; that line comes from `/status` in an interactive session or from `claude auth status --text` in a CI job. After that, a reply to a test prompt proves the credentials and role. In CI, the test prompt is this command:

```bash
claude -p "hello"
```